**A refused approval at a car dealership group**

The used-car division of a dealer group already pays for a vehicle-listing writer from its Claude organization. The vendor then sets up a separate customer record for the new-car division, whose manager signs in, chooses the same organization and is turned away.

This is expected behavior in Linked billing, which is in beta on the Claude API. The vendor's customer records are user profiles, and within one OAuth app an organization can link to only one of them. When a customer selects an organization that is already linked to a different profile of the same developer, the approval is refused with `user_profile_already_linked`. Because both divisions share a Claude organization, the vendor should bill them through the one profile that is already linked. A second profile suits only a division that has an organization of its own.